Zero data retention (ZDR) is a data handling status for which Claude Managed Agents is not eligible. The ineligibility covers dynamic workflows, the beta feature that lets an agent write programs running many agents and start runs of them. There is a single exception to the rule: self-hosted Managed Agents under Legacy ZDR.